**Q: I'm inside a Claude Code session in my terminal. How do I see what commands exist, get back to an earlier chat, or change accounts?**

Each of those has a slash command that you type at the Claude Code prompt in the running session:

* `/help` lists the available commands.
* `/resume` continues a previous conversation.
* `/login` switches accounts or re-authenticates you.

Suppose that you logged in with a Claude Pro account and now want to use a Claude Console account: type `/login` inside the session to switch. To pick up work from an earlier conversation, type `/resume`. When you can't recall a command's name, `/help` shows what is available.